A large task may justify parallel subagents while the short summary after it does not. Claude's Python orchestration mode example, which runs `claude-opus-5-6`, handles both in one conversation. The first turn has the mode on by default, so fan-out is pre-approved, and the follow-up has it off:

```python
agent = ModeAgent(MODEL)
print(agent.turn(task))
agent.set_mode(False)
print(agent.turn("Briefly summarize what you found above, no fan-out needed."))
```

The switch comes from the `set_mode` method of the example's own `ModeAgent` class, and its exit notice travels as a mid-conversation system message with the next user turn.